A C++ contractor has his Windows app joining video sessions, but he cannot see where the sound actually enters his program, or how to tell whose voice he is receiving.

In the Zoom Video SDK for Windows, raw audio arrives through callbacks on the delegate interface `IZoomVideoSDKDelegate`, which his class overrides. The "Raw Audio Capture" example in the Zoom plugin from Anthropic's knowledge-work-plugins repository shows two of them. `onMixedAudioRawDataReceived` delivers the combined audio of all participants. `onOneWayAudioRawDataReceived` delivers audio from a specific user and passes that user as a second argument, which tells him whose audio it is. The example notes that per-user audio requires special setup.

```cpp
void onMixedAudioRawDataReceived(AudioRawData* data) override {
    // All participants mixed together
}

void onOneWayAudioRawDataReceived(AudioRawData* data,
                                   IZoomVideoSDKUser* user) override {
    // Audio from specific user
}
```

Both callbacks receive an `AudioRawData*` holding the PCM samples.